**Exact-subject trust policies and new Claude Tag agents**

An exact-subject trust policy on a Claude Tag AWS role turns away every new agent until you add that agent's subject. An agent is Claude's identity in one Slack channel, and new ones appear often. A new channel gets its own agent, apart from cases such as a public channel shared across workspaces in your Enterprise Grid. Every group DM has its own agent too, as does each direct message from a member who has no Claude account.